**Engineer, Owner and member in a tunnel rollout**

Engineer, Owner and member are the three roles that connect and test a Claude Enterprise MCP tunnel on Kubernetes. The engineer, who deployed the tunnel stack, runs `kubectl` and reads the logs. The Owner (an Owner or Primary Owner) creates each custom connector in claude.ai under **Organization settings > Connectors**. The member is someone in the organization who finds the connector in their connector settings, signs in with **Connect**, and then asks Claude to use one of its tools.